A private advisory is the channel for reporting a security issue in the Model Context Protocol (MCP) project. The reporter opens it on the affected repository at this address, replacing `<repo>` with the repository's name:

```
github.com/modelcontextprotocol/<repo>/security/advisories/new
```

Security issues must not be reported in public issues, discussions or pull requests.